"If we bring in AI, who is actually advising my clients?" A veteran planner with thirty years of relationships asks this at a staff meeting. He is willing to hand off the legwork, but he wants the recommendations to remain his.

Anthropic states the split for Claude for Financial Advisors in two sentences: "Claude does the heavy lifting. You give the advice." The heavy lifting is the work around a meeting. Claude pulls from the firm's CRM, custodian, portfolio reporting and meeting notes to prep a client review, and it drafts follow-ups, CRM updates and compliance checks. The human advisor reviews and approves those drafts and is the one who advises the client. For the planner, this means that by Anthropic's description the preparation and paperwork move to Claude while the advice stays with him.